**Review notes on a script that blanks bad memory snapshots (Claude Managed Agents)**

A buggy job filled several memories with junk text. The author wants that text gone from the store's history so that nobody restores it by mistake. In Claude Managed Agents, that history consists of memory versions, the `memver_...` snapshots of a memory store. The script sends these requests for each suspect version, using the beta header that memory store endpoints require, `anthropic-beta: agent-memory-2026-07-22`:

```http
POST /v1/memory_stores/{memory_store_id}/memory_versions/{version_id}/redact
GET  /v1/memory_stores/{memory_store_id}/memory_versions/{version_id}
```

It then logs the `path` from the second response, and it skips any version whose `operation` isn't `"updated"`.

*Comment 1: the order loses data.* RedactMemoryVersion wipes four fields: `content`, `content_sha256`, `content_size_bytes` and `path`. By the time the script reads the version, the path it wants to log has already been cleared. Swap the two requests.

*Comment 2: use the read to confirm the target.* The `GET` is GetMemoryVersion, whose response holds the fields shown in a version listing and also the whole `content`. Placed first, it lets the script check that the snapshot really contains the junk before anything is blanked.

*Comment 3: the `operation` check never matches.* Only three values exist, namely `created`, `modified` and `deleted`. The test should compare against `modified`, and against `created` as well if the job made new memories.

*Comment 4: the log message overstates the result.* It prints "version removed", yet redaction keeps the actor and the timestamps. The record still shows who made the change and when, so "version redacted" is the accurate wording.

*No change needed:* the script can run against an archived store, because API reads and redaction continue to work after archiving.